**Design Note: Adopting the Anthropic SDK for C# as a Dependency**

**Goal.** Our C# applications need to call the Claude API. The Anthropic SDK for C# provides that access, so we are adopting it for new work.

**Platform check.** The SDK's requirement is .NET Standard 2.0+. Each project that will reference it should be confirmed compatible with .NET Standard 2.0 or later before the package is added.

**Installation.** New projects add the SDK with one command:

```bash
dotnet add package Anthropic
```

**Existing projects on the tryAGI client.** An older internal tool uses the community-built tryAGI client, which was formerly published under the package name `Anthropic`. From version 10 on, that name belongs to the official SDK. The tool needs to stay on the former client for now, so its package reference must be changed from `Anthropic` to `tryAGI.Anthropic`.

**License entry.** Our dependency list should record the Anthropic SDK for C# under the Apache License, Version 2.0, with two exceptions noted. The project previously used the MIT License, and versions released before that change are still MIT licensed. Third-party contributions that were merged before the change also stay under the MIT License.

**Decision.** New C# code that talks to Claude references `Anthropic` at version 10 or later. The older tool references `tryAGI.Anthropic` for as long as it depends on the community client.